**Giving every developer a separate LLM gateway key**

An organization rolling out an LLM gateway for Claude Code has two ways to get an individual key to each developer. In the manual route, the key travels through whatever secrets process the organization already has, and the developer puts it in `ANTHROPIC_AUTH_TOKEN`. In the central route, the managed settings file holds one shared command that authenticates to the secrets store under the identity of the developer on that machine and fetches a key for it. The setting that holds this command is `apiKeyHelper`, for example `"apiKeyHelper": "/usr/local/bin/get-gateway-key"`.